A data team at a publishing house feeds very long manuscripts to Claude Haiku 5.5 through the company's Claude apps gateway. Their cost analyst had entered one set of contracted Haiku 5.5 rates, but the contract prices very large prompts separately, and she saw no place for the second set.

The gateway handles this with a `long_prompt` block, added inside Haiku 5.5's row under `pricing.overrides` in `gateway.yaml`. The block carries the model's long-prompt rates and must contain these keys:

* `above_prompt_tokens: 100000`
* `input`
* `output`
* `cache_read`
* `cache_write_5m`
* `cache_write_1h`

The row itself keeps its ordinary rates, and the nested block holds the long-prompt ones. This option requires Claude Code v2.1.334 or later, so she should confirm the gateway's version before adding it.